**First time doing this: I picked manual provisioning for the MCP tunnel Helm chart. Where do I begin, and what should I write down?**

Begin in the Claude Console. For MCP tunnels on Claude Platform (research preview), manual provisioning always starts with a tunnel you create there. Get its tunnel token from the Console, then open the tunnel's detail page and record the tunnel domain. The domain goes into `values.yaml`:

```yaml
setup:
  enabled: false

gateway:
  config:
    tunnel_domain: YOUR_TUNNEL_DOMAIN_HERE
```

`gateway.config.tunnel_domain` is required whenever `setup.enabled` is false. Installs with `setup.enabled` true handle it differently: the chart takes the domain from the Secret and injects it as a `-tunnel-domain` flag instead.